**Does a mid-chat boost wear off by itself?**

A woodworking assistant chats at `low` effort on Claude Sonnet 5.5 and offers a "work this out carefully" button for tricky cut lists. Its developer assumes the boost applies to one reply and then expires. It doesn't.

The button uses a per-message effort change, a beta feature that adjusts how much Claude Sonnet 5.5 thinks partway through a conversation while keeping the prompt cache. Each change holds for every later turn until another change replaces it, so a one-time boost takes two changes:

1. The session runs at `low`.
2. Add a change to `high` before the user's hard problem.
3. Claude answers the problem.
4. Add a change back to `low`.

Without step 4, later small talk about sandpaper also runs at `high`. These changes need adaptive thinking. With the `between_tools` thinking setting, they return a 400 error.